Five minutes is the longest window that a self-hosted Claude Managed Agents server can spend still answering requests once it has been told to stop. Throughout that window, the readiness probe reports `not_ready`. No such window exists unless one is configured, since the default length is `0s`. The duration, up to `5m`, goes in `server.shutdown_delay`, whose environment variable is `CMA_SERVER__SHUTDOWN_DELAY`.